An in-house lawyer, Helen, is reviewing the rules her company's engineers will follow when they contribute to the Model Context Protocol (MCP) project. Some of them look stricter than she expected. She wants to know whether they add new legal duties and what happens if one of them conflicts with the law.

The MCP Antitrust Policy answers both questions. It describes itself as conservative and as intended to promote compliance with the antitrust laws, meaning applicable state and federal antitrust and trade regulation laws and the applicable competition laws of other countries. It is not intended to create duties or obligations beyond what those laws actually require. Where the policy and the antitrust laws are inconsistent, the laws preempt and control. Helen can therefore treat the law as the deciding authority in any conflict.